**The "one front door" legal artifact**

"Give every Legal question one front door" is how Anthropic describes one of Claude's legal artifacts, the ready-made templates in Claude for legal teams. The team adds its approved guidance and a record of who covers what. Colleagues then ask in plain words. Routine questions get an answer straight away, and everything else goes to the right lawyer with a status that can be tracked: on time, at risk, late, or waiting on the requester.